**A redirect on `auth.example.com` that the homepage doesn't cover**

A developer sets a redirect URI on `auth.example.com`, keeps the Linked billing app's homepage on `app.example.com`, and finds that the homepage's domain doesn't include the redirect. Moving the homepage up to `example.com` fixes the coverage, as both names are subdomains of it. The cause, in the Claude Platform OAuth beta, is that the two hostnames are sibling subdomains, and neither one covers the other.